Staff at a ski resort are asked to sign off on every single step of the agent that assembles the morning snow bulletin, because the Rust dashboard shows a prompt for each tool call it sees. Only some of those calls are waiting for anyone.

In Claude Managed Agents (beta), a paused call has an `evaluated_permission` of `Ask`. A match guard selects those calls, and the others drop to the empty arm:

```rust
use anthropic::types::beta::sessions::events::{
    BetaManagedAgentsAgentEvaluatedPermission as Permission,
    BetaManagedAgentsStreamSessionEvents as Event,
};

match event {
    Event::AgentToolUse(call) if call.evaluated_permission == Some(Permission::Ask) => {
        confirm(&call.id, approve(&call.name, &call.input)).await?;
    }
    _ => {}
}
```

Both helpers are yours to write. `confirm` sends a `user_tool_confirmation` event with allow or deny. `approve` makes the decision by asking a person or applying your own rule. If the bulletin runs at dawn with nobody watching, `approve` should deny. Never make it allow every paused call.